Revenue by Channel is part C of Step 2 in Task 2 of the initiating-coverage skill, in the equity-research plugin of Anthropic's financial-services repository. It is used only if applicable. Five channels lead to total revenue, and the retail channel has three sub-rows. Without the year columns, the template reads:

```
Direct Sales
E-commerce/Online
Wholesale/Partner
Retail Stores
  Company-owned stores
  Store count
  Sales per store
Other Channels

TOTAL REVENUE
```